**Questions and answers about Phoenix by HG Insights**

*What can a user look up with the Phoenix plugin for Claude?*
Users can query detailed data on three things: the technologies that companies use, the spending patterns of companies, and firmographic profiles. A firmographic profile describes a company as an organization, and data about the technologies a company uses is called technographic data.

*Do any tool names echo those subjects?*
Yes. The names `company_technographic` and `company_firmographic` repeat the two data terms, and `company_spend` and `company_cloud_spend` both contain the word "spend."

*How many tools does Phoenix provide in all?*
There are 15. In addition to the four just mentioned, the plugin offers `company_search`, `company_intent`, `company_contracts`, `company_fai`, `company_operating_signals`, `company_install_time_series`, `company_gov_opportunities`, `company_gov_relationships`, `contact_search`, `contact_enrich` and `web_search`.

*Is Phoenix limited to simple lookups?*
Its listing in the Claude marketplace claims more than that. It says Phoenix answers complex business questions and does so with agent-based automation.

*Which teams is it described as helping, and with what?*
Sales, marketing and strategy teams are the ones named in the listing. The help it describes is support for data-driven decisions about target accounts, market sizing and competitive positioning. A sales team choosing target accounts, for example, could use Phoenix to query which technologies a prospective account uses and what its spending patterns are.